**`/plugin disable` and `/plugin uninstall` for security-guidance**

`/plugin disable` pauses the security-guidance plugin, which reviews Claude's code changes for vulnerabilities, in the Claude Code user scope:

```text
/plugin disable security-guidance@claude-plugins-official
```

`/plugin uninstall` removes it from the user scope:

```text
/plugin uninstall security-guidance@claude-plugins-official
```

Neither action is available when the plugin was enabled through managed settings. In that case `/plugin` refuses **Disable plugin** as well as **Uninstall**.